**`iptables` and `ip6tables` rules that drop sandbox pings**

These `iptables` and `ip6tables` rules drop echo requests from pods on the nodes that host self-hosted Claude Managed Agents sandboxes on Kubernetes. Use them when a ping between two sandbox pods is answered:

```bash
iptables -w -t mangle -I PREROUTING 1 -i veth+ -p icmp --icmp-type echo-request -j DROP
ip6tables -w -t mangle -I PREROUTING 1 -i veth+ -p ipv6-icmp --icmpv6-type echo-request -j DROP
```

Run both on every sandbox node, and at each boot. Change `veth` to the pods' interface prefix from `ip link`. Interfaces with a `master`, like `cni0` on k3s, take that name instead of `veth+`. Ping again and expect `100% packet loss`.